About 150 words is the length of the reply a user receives after asking Claude for Manufacturing for the morning production report. That reply is a summary naming the full page, which goes into the `report-output/` folder. A standalone run publishes nothing and closes on the placement line, "save it over yesterday's". The skill that handles its output this way is `daily-production-report`.